**Q: Does the Claude Enterprise token usage report count web searches too, or only tokens?**

It counts them. Usage rows returned by the Claude API's `GET /v1/organizations/analytics/usage_report` include a `server_tool_use` object for server-side tool usage metrics, and the number of web search requests made is nested in it as `web_search_requests`:

```json
"server_tool_use": {
  "web_search_requests": 10
}
```

The path to read on each row is therefore `server_tool_use.web_search_requests`, and the row above records 10 searches. You need a Claude Enterprise plan and an API key with the `read:analytics` scope. This report is legacy, and `GET /v1/organizations/analytics/usage` in the Usage and Cost Analytics API is the endpoint for new integrations.